**`modelCatalogEnabled` and `modelCatalogUrl`**

`modelCatalogEnabled` and `modelCatalogUrl` are two managed-configuration keys for the signed model catalog, which Claude Desktop on third-party (3P) fetches to label its model picker. Setting `modelCatalogEnabled` to `false` turns off the request to Anthropic. Setting `modelCatalogUrl` to a mirror inside the organization's network is the alternative way to end that connection. Neither key exists in the Enterprise Admin Console, so the catalog can't be turned off there.